**What "Download your data" contains when you close a personal Claude account**

"Download your data" is the copy offered after a member of a Claude Team or Enterprise organization chooses "Start fresh" to close their personal account without moving work. It contains three kinds of content: chats, projects, and memory. It doesn't include the original files you uploaded. Since the closure can't be undone and the account's data will be deleted per Anthropic's data retention practices, the download can't serve as a backup of those uploaded originals.